When you map traffic between components of self-hosted Claude Managed Agents, workers always appear as the side that starts the connection. A worker, which executes the agent's shell and file tools in a sandbox, connects to the server to take work, and the server does not dial back. Your own applications connect to the server too. Anthropic is absent from that inbound picture: it cannot remotely reach either the self-hosted server or the log that the server writes.